Autocomplete offers nothing when an engineer at a wedding planning app looks for a place to put "definition of done" among the arguments for creating an agent session. She wants seating charts checked against her criteria.

Outcomes in Claude Managed Agents (beta) are not a field on `sessions.create()`. An outcome, meaning a task plus a grading rubric, is an event. She creates a normal session and then sends it `user.define_outcome`, shown here in Python:

```python
session = client.beta.sessions.create(
    agent=AGENT_ID,
    environment_id=ENVIRONMENT_ID,
)

client.beta.sessions.events.send(
    session_id=session.id,
    events=[{
        "type": "user.define_outcome",
        "description": "Build a seating chart in .xlsx",
        "rubric": {"type": "text", "content": RUBRIC_MD},
    }],
)
```

The agent begins on receipt. The same event can instead ride in the session's `initial_events` array to save a round trip, where it remains an event under the same rules.